**Questions and answers: per-model behavior on a Claude apps gateway**

*The gateway's `models` list defines an alias with an `upstream_model`. Does Claude Code take the context window from that field?*

No. Claude Code sizes its context window without reading `upstream_model`. If Claude Code doesn't recognize the alias, an administrator has to correct the window for it separately, as for any gateway or custom model ID, before it gets its model's window.

*Terminal sessions on Opus 4.7 compact near 400K tokens although the model has a 1M window. Can they keep the full window?*

Yes. For sessions signed in through `/login` on Claude Code v2.1.334 or later, 400K is the default auto-compact window on Opus 4.7 and later, Sonnet 5 and later, Haiku 5.5, and the Fable models. Adding the organization's `modelSettings` entries to the managed policy's `cli` block in `gateway.yaml` keeps the full window. A policy keyed `code` takes them in its `code` block.

*A policy now sets `promptCacheTtl: 1h` to request the one-hour prompt cache TTL for the main conversation. How is that verified?*

Sign in to the gateway as a user whom that policy matches, then look at which TTL the cache writes used.

*Is one check enough?*

Run it once for each model the gateway serves, selecting the model with `--model`. The setting is only appropriate when upstreams offer the one-hour TTL for all of those models, since a request whose TTL an upstream rejects fails and isn't retried at five minutes.